Content and traffic responsibility for a Claude Enterprise MCP tunnel belongs to the organization rather than to Anthropic, and it covers everything that transits the tunnel. Two server-level tasks come with running the tunnel. The organization requires OAuth sign-in on every MCP server, and it limits each MCP server to the tools that the server's purpose requires. OAuth matters here because the tunnel itself doesn't authenticate to the MCP servers.